**Does `allowed_hosts` cover only shell traffic, or the web tools as well?**

*My Claude Managed Agents agent uses nothing but `web_search` and `web_fetch`, against three documentation sites I know in advance.*

It covers those tools too. Under `limited` networking in Claude Managed Agents (beta), `allowed_hosts` applies to `web_search` and `web_fetch`, so an agent like yours has no need for `unrestricted` networking. Put the three sites in the environment's `networking` value, along these lines:

```json
{
  "type": "limited",
  "allowed_hosts": ["docs.example.com"]
}
```

Also listing the same sites in the `allowed_domains` setting of `web_search` makes it search those sites. One side effect deserves attention: a host added to `allowed_hosts` is open to the sandbox itself, not just to the two web tools.